Picture a PHP worker that posts to the Claude API through its own HTTP code or a third-party client, with the Anthropic PHP SDK nowhere involved. Its OpenTelemetry trace can still connect to the API spans, provided each request carries the trace context of the worker's active span in its headers. The worker adds that context itself. It gets the propagator instance from `TraceContextPropagator::getInstance()` (namespace `OpenTelemetry\API\Trace\Propagation`) and calls `inject` on it with the request headers.

```php
TraceContextPropagator::getInstance()->inject($headers);
```